# Pull request description: correct the sandbox variables in our TypeScript orchestrator

**Background.** This service runs Claude Managed Agents sessions on a self-hosted environment, one container per session. It claims work items (queue entries to be served) with the `WorkPoller` class from the TypeScript SDK's beta helpers. The construction is unchanged:

```typescript
import { WorkPoller } from "@anthropic-ai/sdk/helpers/beta/environments";

const poller = new WorkPoller({ client, environmentId, environmentKey, autoStop: false });
```

**Before.**

```typescript
const env = {
  ANTHROPIC_SESSION_ID: work.id,
  ANTHROPIC_WORK_ID: work.data.id,
  ANTHROPIC_ENVIRONMENT_KEY: environmentKey,
};
```

**After.**

```typescript
const env = {
  ANTHROPIC_SESSION_ID: work.data.id,
  ANTHROPIC_WORK_ID: work.id,
  ANTHROPIC_ENVIRONMENT_ID: work.environment_id,
  ANTHROPIC_BASE_URL: process.env.ANTHROPIC_BASE_URL,
  ANTHROPIC_WORK_SECRET: work.secret,
};
```

**What changed and why.**

1. The two IDs were swapped. The session's ID is nested under `data`, and the ID at the top level identifies the work item.
2. Two variables were missing. The environment ID is read from `work.environment_id`, and the base URL is handed through with whatever value the orchestrator has.
3. `ANTHROPIC_ENVIRONMENT_KEY` is gone. Whoever holds that key can reach every session in the environment, so a container that serves one session must not receive it.
4. `ANTHROPIC_WORK_SECRET` replaces it. This is the per-session credential carried in `work.secret`, and the worker inside the container uses it for its own authentication and for memory stores.

**Deployment condition.** A worker can run on the secret alone from TypeScript SDK 0.125.0. If the image uses a different worker, the minimums are `ant` CLI 1.32.0, Python SDK 1.5.0 and Go SDK 1.72.0. The image must meet its minimum before this change ships.

**Reviewer checks.** The `env` object now holds a secret, so confirm that no log statement prints it, and that it is given only to the container serving that work item's session.